**Q: I'm new to privacy operations and not a lawyer. Why does the claude-for-legal plugin make such a point of the moment I sign a DPA?**

Because of what the signature does. The `dpa-review` skill in the privacy-legal plugin of Anthropic's claude-for-legal repository has a gate before a Data Processing Agreement (DPA) is signed or countersigned. When the configured Role is Non-lawyer, the gate shows this message: "Signing a DPA is a legal act — it binds the company to specific data-protection obligations that flow to regulators and data subjects."

The skill regards reviewing a DPA as research and signing as the consequential act. Right after that explanation, the message asks whether you have reviewed the DPA with an attorney.